**Choosing an effort level for Claude Fable 5: a decision guide**

Effort is the setting that trades intelligence against latency and cost, and on Claude Fable 5 it is the primary control for that trade-off. Pick a starting level from the kind of work:

| Workload | Effort |
|---|---|
| Most tasks (the level to default to) | `high` |
| The most capability-sensitive workloads | `xhigh` |
| Routine work | `medium` or `low` |

*Is a lower setting a big step down?* Claude Fable 5 still performs well at lower effort, and those settings often beat what prior models achieved at `xhigh`.

*When should I turn effort down?* Two signals point that way. One is a task that finishes but takes longer than it needed to. The other is a preference for a faster, more interactive back-and-forth.

*What does higher effort buy?* At higher settings, Claude Fable 5 often checks its own work very well, reasons in sophisticated ways, and gives its most rigorous output.

*What does higher effort cost on easy jobs?* Given routine work, Claude Fable 5 at higher effort can collect more context and deliberate longer than the job warrants. The extra can show up in the output too. Without steering, and particularly at higher effort, the model may survey options it has no plan to pursue, explain root causes at length, produce heavily structured pull request descriptions, or add code comments that narrate the following line.

A team with a mixed queue might therefore run a hard debugging problem at `xhigh`, everyday feature work at `high`, and simple renames at `medium` or `low`.